`message_delta` is where a streaming app learns whether server-side fallback produced an answer. This Claude API beta (header `server-side-fallback-2026-07-01`) retries a refused request on another model, but it does not guarantee an answer, because a refusal is still possible. A stop reason of `refusal` means no model answered and the text should be discarded. A Python SDK check over the streamed response `stream`:

```python
for event in stream:
    match event.type:
        case "message_delta":
            if event.delta.stop_reason == "refusal":
                print("No model answered; discard the text.")
```